Identifying single sign-on callers by a claim such as `email`, rather than `sub` or `oid`, affects the agent tokens that a self-hosted Claude Managed Agents server issues through agent identity: by default they carry no `actor_sub` or `actor_iss` claim. The identifying claim is named in `subject_claim` (default `sub`, or a JSON Pointer when it starts with `/`) in the `auth.issuers` entry. An operator whose provider never alters a person's value for that claim, and never reassigns it, can say so. The server takes this on trust, without verification. The field for it is `stable_subject`, changed from `false` to `true`.